A team hoping to shorten how long session history is kept will get no change by relocating an agent's tools to its own servers. In Claude Managed Agents (beta), retention of session history and compliance coverage are independent of the sandbox choice. They hold equally for a cloud environment, which Anthropic secures, and for a self-hosted sandbox, which you secure. Sessions you no longer need can be deleted.